Topics a survey designer did not think to ask about can surface as themes in the open-ended answers that the structured questions never cover. Finding them means handling each open-ended answer as a mini interview note: tag it with themes, tally how often each theme occurs across responses, and collect representative quotes per theme. That procedure is the open-ended response analysis in synthesize-research, a skill of Anthropic's product-management plugin in anthropics/knowledge-work-plugins on GitHub.